`/claude-api api-version` is a Claude Code command added in release 2.1.307. Claude Code is Anthropic's agentic coding tool, used from the terminal or an IDE, and this command is run inside a session. Its job is to move code that uses the Claude API to API version `2026-10-21`.

```
/claude-api api-version
```